**The `me` keyword in Zoom REST API paths**

`me` is the keyword that Zoom User OAuth apps must put in REST API paths where a `userId` would otherwise go. The authentication-flows guide of the partner-built Zoom plugin for Claude marks this as a requirement for apps using the Authorization Code flow. A path that names a specific user ID fails with "Invalid access token":

```bash
# CORRECT for user OAuth
GET /v2/users/me/meetings

# WRONG for user OAuth — will return "Invalid access token"
GET /v2/users/abc123/meetings
```